**How does the MCP tunnel's proxy pick up a TLS cert I issued? I don't see where to point the Helm chart at it.**

It reads it from a Kubernetes Secret. For a Claude Enterprise MCP tunnel on the "Your own server certificate" option, once the certificate has passed its check, replace the existing `certificates` block in `values.yaml` with:

```yaml
certificates:
  serverCertSecret: tunnel-tls
```

Then change into the directory that contains the certificate and its key, and create the Secret:

```bash
kubectl -n mcp-tunnel create secret generic tunnel-tls \
  --from-file=tls.crt --from-file=tls.key
```

Use your own install name in place of `mcp-tunnel` if you picked a different one. This option runs no renewal job, so renewing the certificate before it expires is up to you.